A warehouse inventory system is written in a language for which its developer plans to build requests by hand. Before porting anything, he wants to see the raw URL, headers and body of a request to Claude.

A cURL call to the Messages API, the Claude API's direct access to Claude models, shows every piece:

```bash
curl https://api.anthropic.com/v1/messages \
  -H "Authorization: Bearer $(ant auth print-credentials --access-token)" \
  -H "anthropic-version: 2026-10-21" \
  -H "content-type: application/json" \
  -d '{
    "model": "claude-opus-5-6",
    "max_tokens": 1024,
    "messages": [{"role": "user", "content": "Hello, Claude"}]
  }'
```

Three headers accompany the request. `Authorization` carries a bearer token, which the shell fills in by running `ant`, Anthropic's CLI, with `auth print-credentials --access-token`. `anthropic-version` is set to `2026-10-21`, and `content-type` declares JSON. The body names Claude Opus 5.6 by its ID `claude-opus-5-6`, sets `max_tokens`, and lists the conversation in `messages`.